**Separate methods for approving a tool and returning its result?**

*I've been hunting through autocomplete on the Anthropic Python client for one method that approves a Managed Agents tool call and another that submits tool output. What am I missing?*

One method posts both: `client.beta.sessions.events.send`. It takes the session ID and an `events` list of event dictionaries, and each dictionary's `type` says what you are sending. The ID can be positional (`session.id`) or a keyword (`session_id=session.id`), and this example uses each form once:

```python
client.beta.sessions.events.send(
    session.id,
    events=[{
        "type": "user.tool_confirmation",
        "tool_use_id": event.id,
        "result": "allow",
    }],
)

client.beta.sessions.events.send(
    session_id=session.id,
    events=[{
        "type": "user.custom_tool_result",
        "custom_tool_use_id": event.id,
        "content": [{"type": "text", "text": "All 42 tests passed."}],
    }],
)
```

The first call approves a paused call, and the second returns the custom tool's output. In both, `event` is the `agent.custom_tool_use` event being answered.